**Our DBA asked whether upgrading self-hosted Claude Managed Agents to 0.20.0 needs anything from her besides the backup. We wrote our own connection strings, and I think there's a pooler. What do I tell her?**

Ask her two questions. First, is the pooler PgBouncer running in transaction mode? Azure's built-in one counts. If so, you need to change how your servers connect before you upgrade, because otherwise sessions can end permanently. This can't wait until after the switch.

Second, ask her to review each connection string that your team wrote. Some forms of connection string stop the 0.20.0 server from starting, so check them ahead of the maintenance window.